The non-lawyer gate in the ip-legal `clearance` skill, a first-pass trademark triage in Anthropic's claude-for-legal repository, tells users where to look for a licensed attorney, solicitor, barrister or other authorised legal professional. It calls the professional regulator's referral service the fastest starting point. That means the state bar in the US, the SRA or Bar Standards Board in England & Wales, the Law Society in Scotland, Northern Ireland, Ireland, Canada or Australia, or the equivalent body in the user's jurisdiction. It also notes that INTA, the International Trademark Association, maintains a member directory of registered trademark practitioners.